**Questions and Answers: Claude Cowork Outside Software Teams**

*Has Claude Cowork been tried by teams that do not write software?*

Yes. Thomson Reuters piloted it with Claude Enterprise across teams that don't typically build software. The pattern that the company observed was non-developers moving further into automation and light prototyping, using their everyday documents and data as the material.

*How were skeptical employees won over in that pilot?*

According to Anthropic's guide "Deploying Claude across your organization", the skeptics at Thomson Reuters converted after running real workflows for a couple of hours. The guide is explicit that the change did not come after a demo.

*What is left for people to do?*

Thomson Reuters CTO Joel Hron said that the human role becomes "validation, refinement, and decision-making. Not repetitive rework." He also said that Claude Cowork "helps teams do work at a scale that was hard to justify before."

*What does a department-wide setup look like?*

Anthropic points to its own Legal plugin. In Anthropic's five-level maturity model for Claude Cowork, the plugin is the example of Level 4, the top level, at which each department runs a curated bundle provisioned by an admin. The Legal plugin covers three kinds of work: intake triage, regulatory monitoring and exec updates. These were encoded once and shared with the whole team.